**Q: I thought `tool_choice: {"type": "any"}` was the standard way to guarantee a tool call. Why does Claude Opus 5.6 reject it?**

Claude Opus 5.6 doesn't support forced tool use. Both forcing types of `tool_choice`, `any` and `tool`, return a 400 error:

```text
tool_choice: type "tool" and "any" are not supported for this model.
```

The token counting endpoint rejects them too, so check those calls along with your Messages API requests. This is a breaking change for code migrating from Claude Opus 5, 4.8, 4.7, 4.6, 4.5, 4.1 or Claude Sonnet 5. Switch the type to `auto`, pair it with strict tool use or structured outputs, and state in the prompt when the tool applies.